# Workspaces and roles in the Compliance API activity feed

The Compliance API reports activity for the authenticated tenant through `GET /v1/compliance/activities`. Each activity has a type, and the `activity_types[]` query parameter narrows the list to the types you name. A workspace and the roles around it produce four groups of types.

**Membership.** Changes to who belongs to a workspace appear as `platform_workspace_member_added`, `platform_workspace_member_removed` and `platform_workspace_member_updated`. Reads are logged as well: `platform_workspace_member_viewed` means that a member was viewed, and `platform_workspace_members_listed` means that the members were listed.

**Configuration.** An update to the workspace is `platform_workspace_updated`. Rate limits use two types. `platform_workspace_rate_limit_updated` covers both the creation of a limit and a later change to it, while `platform_workspace_rate_limit_deleted` marks its deletion. Enabling the zero data retention override for a workspace produces `platform_workspace_inference_data_retention_enabled`.

**User profiles.** `platform_workspace_user_profile_attached` records that a user profile was attached to a workspace. The attachment has a consequence for API callers, because inference requests served by that workspace must name the profile.

**Roles.** An admin's work on an RBAC (role-based access control) custom role is recorded as `rbac_role_created`, `rbac_role_updated` or `rbac_role_deleted`. Giving that role to a principal is `rbac_role_assigned`, and taking it away is `rbac_role_unassigned`. Three further types concern roles: `role_assignment_granted`, `role_assignment_revoked`, and `primary_owner_transferred`, which shows the primary owner role passing to another member of the organization.

This request lists only additions to and removals from workspaces:

```http
GET /v1/compliance/activities?activity_types[]=platform_workspace_member_added&activity_types[]=platform_workspace_member_removed
```

The `activity_types[]` filter cannot be combined with `exclude_activity_types[]` in one request.